**Glossary: prompt-related terms in `/claude-api latency-optimize`**

These entries cover the vocabulary that `/claude-api latency-optimize`, the Claude API latency workflow, uses when the prompt is under discussion.

**Lever.** A kind of change that might shorten the wait for a completed task.

**Input tokens lever.** The lever consulted when someone asks whether a prompt can be shorter or cleaner. The answer is worked out for the specific code: what the prompt holds, what could go, and which part of the wait a shorter prompt moves.

**Output tokens lever.** The lever consulted when the model and effort level are already settled and prompt wording is the subject. The first step is to identify where wording can shorten the wait in this code and where it can't. Any hillclimb run comes afterward.

**`/claude-api prompt-audit`.** A subcommand whose pattern tables and keep list are the reference for instructions that are dated, repeated or contradict each other.

**Read-only audit.** The way latency work uses `prompt-audit` when the prompt text itself is the lever. It asks nothing, runs none of the audit's billed checks, and produces neither the full report nor the diff. Findings are folded briefly into the answer: where, which pattern, and what to do.

**Proposal.** The status of every edit that such an audit suggests. An edit keeps that status until the project's eval shows that quality held and a measurement shows that the wait fell on that workload.

**`/claude-api hillclimb`, goal "Cut latency".** A subcommand run that tries different prompt wordings against the project's eval. It needs a runnable eval, so a project without one addresses that gap first.

**`/claude-api build-eval`.** The subcommand offered, once, to a project that has no eval. Timings taken without an eval carry the label "quality not checked".